A warehouse clerk reorders packing supplies through an assistant connected to a Model Context Protocol (MCP) server. Every time, she types the same supplier name, enters the same quantity and picks the same shipping option, although the server already knows all three. She asks the team's developer why the form cannot start filled in.

This is the problem that the MCP proposal SEP-1034 (created 2025-07-22, Final) addressed. In elicitation, where a tool requests information from the user on demand, only `BooleanSchema` supported defaults. Servers could not offer sensible defaults for text inputs, numbers or enum selections, so users manually entered obvious information.

The developer can add an optional `default` to the string, number and enum fields of the elicitation schema. Clients that support defaults SHOULD pre-populate those fields, while other clients MAY ignore them. The current MCP specification holds the authoritative requirements.